`enableLogByDefault` and `enableGenerateDump` are two fields of `InitParam` in the Zoom Meeting SDK for Windows. Setting the first to `true` turns on SDK logs, and setting the second to `true` turns on crash dumps. The Zoom plugin's troubleshooting guide, written for SDK v6.7.2.26830, shows both:

```cpp
InitParam initParam;
initParam.enableLogByDefault = true;  // Enable logs
initParam.enableGenerateDump = true;   // Enable crash dumps
```

The logs are found in `%APPDATA%\Zoom\logs\`, which corresponds to `C:\Users\[username]\AppData\Roaming\Zoom\logs\`.